`write:plugins` is the more powerful of the two Plugins API scopes on an Enterprise Admin API key. It uploads plugins and new versions, picks the version that members are served, changes installation settings, and deletes plugins. Deletion extends to members' personal plugins. `read:plugins` handles the other side: reading plugins and their settings and downloading plugin files. The write scope doesn't cover those read endpoints, so pair the two when both are needed.